# Decision Guide: Which Part of commerce-builder Fits the Job?

commerce-builder is the Claude Code plugin in the anthropics/commerce-agents repository for building shopping and merchant agents. It has commands, which carry out a task, and skills, which hold rules for an area of design. This guide matches common situations to its four commands and to four of its six skills.

**When there is a task to carry out, choose among the four commands:**

- To create a new agent, use `/scaffold-commerce-agent`.
- To add one flow to an existing agent, use `/add-commerce-flow <flow>`.
- To build an eval suite, use `/author-commerce-evals`.
- To compare an agent you already run with the reference, use `/review-commerce-agent`.

**When there is a design question, look to a skill:**

- *Should this rule live in a tool description, the prompt or a skill?* That choice of layer belongs to `commerce-architecture`, which also holds the rules for the backend interface and for one model per conversation.
- *Are requests hitting the cache?* `commerce-prompt-caching` covers how to check, and how to keep the static prompt and tool list byte-stable.
- *How is a new component added?* Turn to `commerce-ui-tools`, whose rules extend to presentation tools, server-side enrichment and the event stream.
- *What rules apply to memory writes or identity?* Both sit in `commerce-trust-safety`, alongside fencing, provenance and caps, gate state and adversarial cases.

The other two skills are `commerce-evals` and `commerce-merchant-operations`.